**How to roll back from adaptive thinking to a thinking budget (Claude API, Python SDK)**

Adaptive thinking lets Claude decide when to think, with depth set by `output_config.effort`. Extended thinking, the older and deprecated mode, uses a fixed `budget_tokens` budget. These steps undo a migration from the second to the first.

1. **Check the model.** Rollback works on Claude Opus 4.6 and Claude Sonnet 4.6. It is not possible on Claude 4.7 and later models, which return a 400 error when `thinking.type` is `"enabled"`.
2. **Pick the moment.** Restore the budget between turns of the conversation.
3. **Change the thinking setting.** Replace `thinking={"type": "adaptive"}` with the type `"enabled"` and a `budget_tokens` value:

```python
client = anthropic.Anthropic()

prompt = (
    "A $120 jacket is 25% off, and I have a $15 coupon. Sales "
    "tax is 8%. Which should the store apply first for the "
    "lowest total, and what do I pay?"
)

response = client.messages.create(
    model="claude-sonnet-4-6",
    max_tokens=16000,
    thinking={"type": "enabled", "budget_tokens": 10000},
    messages=[{"role": "user", "content": prompt}],
)

for block in response.content:
    if block.type == "text":
        print(block.text)
```

4. **Expect one cache miss.** The thinking settings belong to the cached prompt, so the first request sent after the rollback on Claude Opus 4.6 or Claude Sonnet 4.6 misses the prompt cache. Moving to adaptive thinking caused the same kind of miss on the first request after that change.

The example sends `claude-sonnet-4-6` a budget of 10000 tokens with `max_tokens` at 16000. For Claude Opus 4.6, the model ID is `claude-opus-4-6`.